Logs from a land-surveying agent show a pattern: a drone-photo stitching job is three minutes in, the API is briefly overloaded, and seconds later the job is cancelled. The culprit looks like the cleanup code in the loop's `finally` block, which stops all unfinished jobs.

The cleanup is only the last step. The agent runs on `claude-opus-5-6` with async tools on the Messages API, so slow custom tools keep working after a `status: "running"` reply while the hand-written loop sends further requests. The SDK client retries 2 times by default. A short overload can use those up and end the loop within seconds, and `finally` then stops the work that is still running.

The fix is to raise the client's retries, for example `max_retries=10` on the Python SDK client. The other SDKs need their retries raised as well.